The owner of a pottery-studio class site has asked a colleague to register it so students can log in with Claude accounts, and the colleague wants every answer ready beforehand.

An OAuth app for signing in with Claude (a Beta Service) starts from the OAuth apps page in the Claude Console, where **Create** opens a form with four values:

- **App name:** what students see when they approve a sign-in, so the studio's familiar name suits it.
- **What the app can do:** only **Sign in with Claude for individuals**.
- **Authentication mode:** the client type. The site runs a server, which makes it a confidential client.
- **Redirect URI:** the address in the studio's product that the browser returns to after sign-in. For a connector, it is an address on the connector's authorization server.

Accepting the Linked Identity Terms follows these fields.